**`hello` and `born` messages**

`hello` and `born` are the two message types that MCP App widget copies exchange when electing the newest instance in a Claude conversation. Each widget opens a named `BroadcastChannel`, and its `announce()` function posts `hello` first and `born` second. Both carry the instance ID and the election key, made of `orderKey` and `seq`. A sibling that hears `hello` answers with a `born` message of its own. In TypeScript:

```ts
const channel = new BroadcastChannel("my-app-cart-supersede");

function announce() {
  channel.postMessage({ type: "hello", instanceId, orderKey, seq });
  channel.postMessage({ type: "born", instanceId, orderKey, seq });
}
```